**Naming a Claude Code session without the terminal**

Setting a session's name doesn't always require a CLI command. One option is to rename the session in the desktop app. Another is to change the name on claude.ai or in the Claude app and have it carry over to the Claude Code CLI. That carry-over applies to a Remote Control session, and it depends on running Claude Code v2.1.221 or a later version.